A bicycle manufacturer's sourcing agent on the Claude API gathers supplier catalogues, then drafts a shortlist. Once gathering ends, the team's backend replaces each catalogue in the history with a one-line note like "Supplier B: alloy hubs in stock."

This technique is client-side pruning: collapsing bulky tool results to one-line extracts when a work phase completes. It rewrites earlier turns, which is a problem on models that run the preserved-thinking check, a comparison of the conversation as the client sent it. On those models the prune invalidates every thinking block (stored model reasoning) that comes after the edit, and Anthropic's preserved-thinking migration guide lists this case as having no workaround.

The team should look up its model on the Preserved thinking page. If the model runs the check, catalogues are best sized before they are first sent and cleared later through server-side context editing or compaction. On other models, the prune still works.